Dana has collected Claude's replies to a batch of open-ended gardening questions, but the person who can judge them is a horticulturist who does not run Python. The Claude Cookbook recipe "Building evals" (March 3, 2024) gives two ways to finish human grading, in which a person scores each output against its golden answer (here, instructions on what a correct reply contains). The developer can evaluate the outputs against the golden answers personally. The developer can also write the outputs and golden answers to a CSV file and hand it to another human grader, which suits Dana's case.

Grading is a cost that returns with every re-run of the eval, and manual grading becomes tedious at dozens, hundreds or thousands of questions. For that reason the recipe next shows model-based grading, where Claude scores the same outputs from a grader prompt.